**Where each kind of admin credential goes**

Two credential types could authenticate organization management through the `ant` CLI or the Python, TypeScript, C#, Go, Java, PHP, and Ruby SDKs once they gained the Admin API on August 26, 2026. Each type had its own environment variable. Someone holding an Admin API key supplied it through `ANTHROPIC_API_KEY`. Someone who instead had an OAuth token of the `org:admin` kind supplied it through `ANTHROPIC_AUTH_TOKEN`.